**How to start a budget-capped Managed Agents session in Python**

A session budget limits what a single Claude Managed Agents session can spend. These steps create one with the Python SDK and detect how the turn ended.

1. Install a recent SDK. The `budget` parameter and the cost fields on `session.usage` require `anthropic>=0.121.0`. Budgets use the standard `managed-agents-2026-04-01` beta header.

2. Express the cap in minor units. `amount` is an integer string: `"50"` is fifty cents and `"2500"` is $25.00. Only USD is accepted, and fractional cents are rejected.

3. Pass `budget` to `sessions.create`. Here `analyst` is an agent from `client.beta.agents.create` and `env` is an environment from `client.beta.environments.create`. The cap is ten cents.

```python
import anthropic

client = anthropic.Anthropic()
BETAS = ["managed-agents-2026-04-01"]

session = client.beta.sessions.create(
    agent=analyst.id,
    environment_id=env.id,
    budget={
        "type": "limit",
        "max_list_cost": {"currency": "USD", "amount": "10"},
    },
    initial_events=[
        {
            "type": "user.message",
            "content": [{"type": "text", "text": "Write a brief on observability vendors."}],
        }
    ],
    betas=BETAS,
)
print(session.budget.max_list_cost.amount)
```

The last line reads the configured cap back from `session.budget.max_list_cost`.

4. Stream events until the session goes idle, then check why.

```python
with client.beta.sessions.events.stream(session.id, betas=BETAS) as stream:
    for ev in stream:
        if ev.type == "session.status_idle":
            print(ev.stop_reason.type)
            break
```

With a budget in place, the turn ends for one of two reasons. `end_turn` means the agent finished its work, and `budget_reached` means the cap fired first.